A messaging administrator at a wealth management firm is rolling out the Claude Office add-in for Outlook and must tell a colleague exactly which mail and calendar access to request on the firm's own Entra app. When the add-in manifest sets `graph_client_id`, Microsoft Graph permissions are consented against the firm's app, not Anthropic's, so the firm's registration has to carry them.

The claude-for-msft-365-install plugin lists five for the Outlook (Graph) use case. In the app registration, the path is *API permissions* → *Microsoft Graph* → Delegated, and the permissions are:

```
Mail.ReadWrite
Calendars.Read
People.Read
User.Read
offline_access
```

All five are delegated permissions. After adding them, the colleague finishes with **Grant admin consent** for the tenant. Without that step every user sees a consent prompt, or is blocked if user consent is disabled.